**Worked example: capping spend on a nightly triage agent**

A team runs nightly triage through a Claude Managed Agents scheduled deployment (beta, `managed-agents-2026-04-01`), which creates one session each time its cron schedule fires. They want each night's session limited to $5.

A deployment takes the same `budget` object that a session takes: `{type: "limit", max_list_cost: {amount, currency}}`. The `amount` is a string counted in cents, so $5 is written `"500"`, and `USD` is the only accepted `currency`. In Python:

```python
deployment = client.beta.deployments.create(
    name="Nightly triage",
    agent=agent.id,
    environment_id=environment.id,
    async_tools={"type": "enabled"},
    initial_events=[
        {
            "type": "user.message",
            "content": [{"type": "text", "text": "Triage today's tickets."}],
        },
    ],
    schedule={
        "type": "cron",
        "expression": "0 20 * * *",
        "timezone": "America/New_York",
    },
    budget={
        "type": "limit",
        "max_list_cost": {"amount": "500", "currency": "USD"},
    },
)
```

The POSIX cron string reads minute 0, hour 20, every day, interpreted in the IANA zone `America/New_York`. At each firing the $5 cap is copied onto the new session, and from then on that session acts like any budgeted session.

**Monday, 8:30 PM.** The night's session is still working when the team updates the deployment's budget to `"1000"`, or $10. Deployments accept `budget` on update as well as on create. Monday's session stays at $5, because it keeps the cap it was created with; raising it takes an update to that session itself. Tuesday's session is the first to receive $10.

**Wednesday.** The team sends `budget: null` in a deployment update, which clears the budget.

**Friday.** They add a budget back. Clearing a deployment's budget is reversible, so the update is allowed and applies from the next fired session.